Two models can give opposite answers to one Messages API request. Picture a long document that fits in the context window, sent with an output allowance so generous that the two together exceed the window. Claude Opus 5.6 accepts it, since the input fits. Claude Opus 4.1 adds the input to `max_tokens` (Java and PHP: `maxTokens`; C# and Go: `MaxTokens`) and returns a 400 error for the excess, unless the request carries the `model-context-window-exceeded-2025-08-26` beta header.